**Q: Two oddities in our OpenTelemetry dashboards for Claude Code: the `claude_code.safety_event` panel went empty, and some MCP servers that used to show as `custom` now have names. What happened?**

Both trace back to Claude Code 2.1.312, released October 27, 2026. That version stopped sending the `claude_code.safety_event` OpenTelemetry event altogether, which explains the empty panel.

The same release changed what `mcp_server.name` reports for one specific group of servers: remote MCP (Model Context Protocol) servers with a fixed URL that are declared by plugins from the official Anthropic marketplace. Those had been reported as `custom`, and 2.1.312 began reporting their real names. The change was stated only for servers meeting all of those conditions, so a dashboard filter on `custom` no longer catches that group.